Rep-based confidence intervals (CIs) have a blind spot in evals where a Claude-powered app's tuned prompt stochastically generates the artifact being scored. A rep is one repeat of the eval. If each variant is built a single time and all its reps read that build, the CIs reflect nothing beyond the noise of scoring a fixed build. The build's own run-to-run variance is sampled once per variant, stays invisible to every gate in the hill-climb (the edit-and-rerun loop), and can be the larger of the two terms.